Repository-level settings that tell Git LFS which program to run, such as `lfs.standalonetransferagent` or `lfs.customtransfer.<name>.path`, can stop Claude Code from creating a worktree. A setting you own belongs in the global git config instead. One you don't recognize should be deleted, since an untrusted tool or checkout may be its origin. Try again only once the repository's config no longer holds the key. Claude Code identifies it in the error `Git was not run: the repository's own git config sets <key>`.